**My impression is that S&P - Deterministic Retrieval only pulls whole financial statements, with nothing for single line items or prices. Is that so?**

No, the tool list is wider than that. Besides `get_financial_statement_from_identifiers`, S&P - Deterministic Retrieval has a separate `get_financial_line_item_from_identifiers` tool. Its financial and market data tools also include `get_segments_from_identifiers`, `get_prices_from_identifiers` and `get_capitalization_from_identifiers`. These five belong to the 22 tools shown on the plugin's Claude marketplace page, which names financial analysis as one of the uses that the Kensho-built plugin is ideal for.